"The code looks right" is a judgment that can be reached from a diff without running anything, and it is not enough to call a change finished. A stricter bar requires that each check, or gate, was actually executed, that its outcome was observed, and that the result was spelled out. That bar is the definition of done used by a verification skill, the Claude Code skill that checks Claude's completed work.